Twenty or more unique external contributors, each with merged pull requests to a single repo within the last 12 months, is the measure for people who have grown a community around their project. Anyone whose repo reaches that number counts as a community builder, and Anthropic invites community builders to apply to the Claude for Open Source Program for 6 months of free Claude Max 20x.